# Call trees in html-plan: the `doc-calls` block

The html-plan plugin, found in Anthropic's claude-plugins-community repository, turns a plan into one HTML page of nested claims. Its `doc-calls` block shows what changes as call trees, with one call on each line.

```html
<doc-calls title="Scheduling" caption="Tap the second call to open its code.">
<script type="text/plain">
~ <Composer/>                                  @ web/src/composer/Composer.tsx:41
+   <**SendLaterMenu**/>                       @ web/src/composer/SendLaterMenu.tsx:12
+     POST /api/scheduled                      @ web/src/api/scheduled.ts:9
-   legacyQueue(message)                       @ web/src/composer/queue.ts:30   -- no longer used
?   trackScheduled()                           @ web/src/metrics.ts:14          -- proposed; strike it if not wanted
    saveDraft()                                @ web/src/drafts.ts:22
</script>
</doc-calls>
```

Column 0 carries the mark. A `+` is a new call, `-` a removed one, `~` a changed entrypoint, `?` a proposed call drawn dashed, and a space is context. Entrypoint text begins at column 2 whether or not it is marked, and every deeper level adds 2 spaces. A blank line begins another entrypoint.

Bold separates two kinds of addition. `**SendLaterMenu**` is a new symbol, whereas the unbolded `POST /api/scheduled` row is a new call to something that already exists. Each line closes with `@ path:line`, plus `-- one clause` when needed.

The location is what makes a row open. Tapping a row shows the code there, because pack, the tool that bundles the page, embeds ±6 lines when it finds the file through `--root <repo>` or `ref="<sha>"`. A file that does not exist yet opens nothing. A new function in an existing file cites the line it goes after. In either case the important one should get a level-3 claim (the level that shows code) with a sketch, and the tap opens that claim too.

Readers can strike or comment on any marked row; both buttons appear on hover or after a tap. Striking a row removes its subtree with it, and the response lists it. The `files` attribute adds a pane of touched files, and `<template for="symbol">…</template>` hangs any block off a row. The skill asks for trees under about 15 rows.